**Worked Example: Outlining Dosing for a Hypothetical Oncology Trial**

Suppose a writer is drafting a protocol for a chemotherapy drug given to participants who have no available therapeutic alternatives. The writer follows Section 6.1.2, Dosing and Administration, of the FDA Clinical Protocol Template in the clinical-trial-protocol skill of the anthropics/healthcare repository.

The first paragraph explains how each participant's dose of study drug and control product is selected. Because the intervention is a drug, the writer covers timing (such as time of day and interval), how long participants receive it, the planned route of administration, and how dosing relates to meals.

The second paragraph gives the starting dose and schedule for both products, with the maximum and minimum duration for participants who continue in the study. The template notes that in some oncology trials for participants without therapeutic alternatives, intervention continues even after disease progression. If this trial is such a case, the writer considers an alternative design that lets participants roll over to a continued treatment arm and includes instructions to guide its implementation.

Toxicity comes next. The anticipated dose-limiting effects must be stated explicitly. If applicable, the writer also sets out the conditions for a dose change, particularly failure to respond or toxic or untoward changes in stipulated indicators. White blood cell count is the indicator that the template offers for cancer chemotherapy.

The last paragraph addresses practical use. It holds any specific instructions to participants on when or how to prepare and take doses, the handling of delayed or missed doses, and safety precautions for administration. If the drug is thawed or mixed, the writer discusses the maximum hold time before administration, where appropriate.